The `support` tool category in the freeform breakout of Anthropic's Agent SDK workshop draws on two data files, `customers.json` and `tickets.json`, placed in the breakout's data directory. The `customers.json` file is a JSON array of customer records. Each record has an `id` prefixed `C-`, along with `email`, `name`, `plan`, `status` and `notes` fields:

```json
[{"id": "C-...", "email": "...", "name": "...", "plan": "...", "status": "...", "notes": "..."}]
```